**`forceRemoteSettingsRefresh` and managed settings precedence in Claude Code**

`forceRemoteSettingsRefresh`, the key that makes the Claude Code CLI exit when the startup fetch of server-managed settings fails, is an exception to the usual precedence among managed sources. Claude Code honors it when any admin-controlled managed source sets it, even with a cached server-managed payload present. A server-delivered value is read from the cached settings, so also set the key in an endpoint-managed source, such as an MDM profile or the system `managed-settings.json`:

```json
{
  "forceRemoteSettingsRefresh": true
}
```